**I'm new to contributing and I'm preparing a change for anthropics/claude-quickstarts. I assume the PR form lets me say which project I touched, with some option for when it's none of them. Is that right?**

Yes, that's right. The pull request template in the anthropics/claude-quickstarts GitHub repository (`.github/pull_request_template.md`) has a section headed Quickstart, a quickstart being one of the repository's starter projects for the Claude API. It offers four checkboxes:

```markdown
## Quickstart
- [ ] Computer Use Demo
- [ ] Customer Support Agent
- [ ] Financial Data Analyst
- [ ] N/A
```

Three of the boxes name a project: Computer Use Demo, Customer Support Agent and Financial Data Analyst. The fourth, N/A, is the only choice that doesn't name one.